**reg-feed-watcher with no materiality threshold set**

The `reg-feed-watcher` skill in Anthropic's claude-for-legal repository (regulatory-legal plugin) sorts new regulatory items into materiality tiers using a threshold from the user's config. When that threshold is empty, the skill has Claude fall back to the default tiers and append a note that starts: "This output used the default materiality tiers because your configuration doesn't have custom thresholds set." The note goes on to say the thresholds can be tuned with `/regulatory-legal:cold-start-interview --redo` or by editing `~/.claude/plugins/config/claude-for-legal/regulatory-legal/CLAUDE.md`.